**Q: My understanding is that CREparser shows the abstract first and leaves all the checking of numbers and dates to me. Right?**

That isn't how the listing describes it. According to its Claude marketplace listing, CREparser Lease Abstraction does its checking ahead of display: "CREparser finds every quoted clause in the PDF and checks each figure and date before anything is shown." Two steps are named there. The first is locating each clause that gets quoted within the lease PDF itself. The second is checking each figure and each date. Both are said to happen before you see any result. This is the listing's own claim about how the connector works, and it goes along with the listing's statement that every term in an abstract links to its highlighted clause.